When a seller appeals a rejection, a support agent has to work out which policy paragraph the automated check came from, and the engineer's if-statements carry no such link.

The JSON rule language in the Claude Cookbook guide "Content policy enforcement with Claude" keeps that link inside each rule. A rule carries `id`, `policy_ref` (the clause number), `policy_text`, `action`, a `when` condition describing the violation and, optionally, a `scope` condition saying where it applies. This is the guide's synthetic example:

```json
{
  "id": "5.1_nj_gambling_helpline",
  "policy_ref": "5.1",
  "policy_text": "Gambling creatives running in New Jersey must display the 1-800-GAMBLER helpline.",
  "action": "block",
  "scope": {"all": [
    {"field": "state", "op": "eq", "value": "NJ"},
    {"field": "ad_category", "op": "eq", "value": "gambling"}
  ]},
  "when": {"not": {"field": "disclaimer_text", "op": "regex", "value": "1-800-GAMBLER"}}
}
```

`action` is `block` (reject) or `flag` (human review). If it is missing, the Python engine defaults to `flag` through `rule.get("action", "flag")`.